**Deciding whether Flexpa for Claude fits a health question**

Flexpa is a health data interoperability company. Its connector in the Claude marketplace gathers a person's health records, from the doctor's office to health insurance, in one place and supports plain-language questions about their care. Whether it suits a given question depends on what is being asked.

**You want to recall your clinical history.** This is a listed use. Flexpa says you can ask about your conditions, your medications and prescriptions, allergies, immunizations, procedures and visits, as well as your care plans and your care team.

**You want to see a test result.** The connector covers this too. It handles whole lab panels and individual observations, and both come with reference ranges and abnormal flags.

**You want to find something written in a note.** Clinical notes and other documents are included, and full text search extends across your entire record.

**You want to review another person's records.** That falls outside the stated purpose. The listing says, "This connector is for reviewing your own records."

**You want to decide on treatment or get medical advice.** Flexpa rules this out. In the company's words, the connector "is not a clinical decision-making tool and does not provide medical advice." Seeing that a lab value carries an abnormal flag is a review of your record, which the connector supports. Deciding what to do about that value is a clinical decision, which it is not meant for.